Users on Amazon Bedrock lose the ability to pick up a session saved on the SSH host through `/resume` when their Claude Desktop runs preinstalled copies of the remote server and Claude Code for SSH remote sessions. The setting responsible is `sshHostProgramsPreinstalled`, which administrators enable for Linux hosts that don't run programs from home directories or where policy has root install programs.